**Why a customer receives a budgetary estimate**

A customer document headed as a budgetary estimate, silent on how the figure was estimated, is what results when a part's geometry came from text alone. Inside the plant the same output is labelled ROM on the internal sheet. It stays non-firm whatever happens next: no override and no approval at Gate 3, where the estimator rules, turns it into a firm quote. The claude-for-manufacturing plugin's geometry estimate contract requires this of `quote-build` whenever `origin` is `built_from_text` or `geometry_path` is `A`.